**The `description` on my memory store already tells Claude what's inside. Isn't `instructions` redundant? How long can it be?**

They work at different levels in Claude Managed Agents. A memory store (public beta) has a `name` and `description` that belong to the store itself. The optional `instructions` field lives on the `memory_store` entry in a session's `resources[]`, and it gives guidance about that store for that session, in addition to the `name` and `description`. Its limit is 4,096 characters.

In Python, a release-notes session might use this entry:

```python
{
    "type": "memory_store",
    "memory_store_id": store.id,
    "instructions": "Past release notes. Match their structure when drafting the new one.",
}
```

A different session can attach the same store with different `instructions`, or with none.